Code intelligence and diagnostics for C# in Claude Code come from a language server plugin that Anthropic keeps among its own plugins. Developers looking for it in the claude-plugins-official repository on GitHub will find it under `/plugins`, the folder reserved for plugins that Anthropic develops and maintains. Its name is csharp-lsp, and its README sits at `plugins/csharp-lsp/README.md`.